Before writing any code for a hiking-trail conditions app, a developer wants to see one raw reply from `claude-opus-5-6`. She has signed in with `ant`, Anthropic's command-line tool for the Claude API, and wants curl to use that login. The documented call to the Messages endpoint puts the login's OAuth token in a bearer header:

```sh
curl https://api.anthropic.com/v1/messages \
  -H "Authorization: Bearer $(ant auth print-credentials --access-token)" \
  -H "anthropic-version: 2026-10-21" \
  -H "content-type: application/json" \
  -d '{"model": "claude-opus-5-6", "max_tokens": 1024, "messages": [{"role": "user", "content": "Hello"}]}'
```

Three headers are sent: authorization, API version and content type. No OAuth beta header is among them. Should a raw HTTP call of this kind answer 401, it is worth adding `-H "anthropic-beta: oauth-2025-04-20"` and trying again, since the Python and TypeScript SDKs send that header with OAuth tokens.